**Can my Claude Code mod control how big its pane is?**

*My pane has a lot of content. Is there a width or height setting?*

Two fields on `$.ui.open` cover this, and which one matters depends on where the pane sits. When the pane is above the prompt, `rows` is the height you ask for, and leaving it out gives a third of the space. When the pane is a sidebar beside the transcript, `columns` is the width you ask for, capped at 45% of the terminal's width.

```javascript
await $.ui.open({ id: 'hello-tabs', rows: 15, columns: 60 })
```

A width the user set by resizing a pane beside the transcript takes priority over `columns`. In the VS Code extension neither field has any effect: it ignores `rows` and `columns` and sizes the pane itself.